Marisol maintains a Claude Code plugin for her bioinformatics lab and is drafting instructions for an automated helper that reviews analysis scripts. Her first line reads "I am a careful reviewer and I will check each script," and she wonders whether that voice is right.

The agent-development skill in the plugin-dev toolkit (GitHub repository anthropics/claude-plugins-official) advises against it. In a Claude Code plugin, an agent is an autonomous subprocess defined in a Markdown file, and the body of that file becomes the agent's system prompt. The skill says to write it in second person ("You are...", "You will..."), addressing the agent directly, and lists first person ("I am...", "I will...") among the things to avoid.

Marisol rewrites her opening on the skill's template:

```markdown
You are [role] specializing in [domain].
```

She then changes every "I will" in the remaining text to "You will."